**Can my teammates and I edit what Mutiny's agent makes, or is it locked once generated?**

It isn't locked. Mutiny's architecture emphasizes collaboration between people and agents, according to Anthropic's case study of the company. CTO Nikhil Mathew put it this way: "Everything the agent generates is a hundred percent editable in the browser. It can stream in real time, and it's fully multiplayer." He added: "You can have multiple people and agents working together in the same workspace." By his description, a team can revise a generated pitch deck or business case together, with agents working alongside them.